**`billing_error` in the last line of a chat completions stream**

`billing_error` is the `error.code` value that marks a cut stream on the Claude API's `/v1/chat/completions` endpoint under Claude Platform OAuth linked billing (beta), the feature that charges requests to a customer's linked organization. It sits in an OpenAI error object on the stream's final `data:` line. The HTTP status remains `200`, and no `[DONE]` line comes afterward. The underlying condition is `linked_organization_billing_unavailable`, but this endpoint puts the error type in `error.code` and doesn't send that more specific code.